**Q: I'd like an alert whenever an admin changes the permission mode settings for Claude Code Desktop in our organization. What should I match on in the Compliance API?**

Match on two update types. Both appear in the `updates` array of `claude_organization_settings_updated` activities returned by `GET /v1/compliance/activities`:

- `claude_code_desktop_bypass_permissions_enabled` for the Claude Code Desktop bypass-permissions mode setting
- `claude_code_desktop_auto_permissions_enabled` for the Claude Code Desktop auto-permissions mode setting

The two modes are recorded separately, so an alert that checks only one type will miss changes to the other. Each entry has `current_value` (after the change) and `previous_value` (before it), both optional booleans that can be null.